**Threads tab in the Overview pane**

The **Threads** tab in a Claude Code project's Overview pane sorts the project's threads, the sessions Claude runs per task, into six state groups:

- **Ready for review**: the pull request is open and awaiting review
- **Waiting on you**: needs your reply or approval, or failed
- **Working**: still running
- **Landing**: the pull request is queued to merge, or approved with auto-merge on
- **Idle**: finished and not waiting on anything
- **Resolved**: marked done

Projects are in public beta on Pro, Max, Ultra, Team, and Enterprise plans.